**Q: Where do the instructions go on a Claude Managed Agents agent? I also want a note saying what the agent is for and a few of my own labels, like the owning team.**

Each of those has its own optional field on the agent object. The system prompt goes in `system`, a string. A description of the agent goes in `description`, also a string. Your own labels fit `metadata`, an object of arbitrary key-value pairs. A JSON body for `POST /v1/agents` using all three alongside the required `name` and `model`:

```json
{
  "name": "Log summarizer",
  "model": "claude-opus-5-6",
  "system": "Summarize build logs and list likely causes of failure.",
  "description": "Summarizes nightly build logs",
  "metadata": {"team": "build-tools"}
}
```

The `team` key is just an example label; you choose the keys.